**Q: Since IT changed a policy, the plugin I keep under `.claude/skills` stopped firing its hooks in Code sessions, and `/plugin-authoring` is gone. Oddly, my ordinary skills still work. What happened?**

That pattern matches `userPluginMarketplacesEnabled` set to `false` in Claude Desktop on third-party (3P), the key that administrators use to stop users from adding or using their own plugin marketplaces. In Code sessions on version 6.28899.2 or later, plugins in `.claude/skills` folders don't load under that setting, so their hooks and MCP servers don't run. Plain skills in the same folders still load, which is why yours keep working. The `/plugin-authoring` command is also off in Code sessions while the key is `false`.